A radio station's scheduling system is deployed by an Argo CD release older than 3.1. While setting up a Claude Enterprise MCP tunnel, the developer looks for somewhere to enter the chart's digest and finds no field that takes it.

Before Argo CD 3.1, the Application uses a source with a `chart` field, and such a source accepts only a version. The tunnel chart therefore can't be pinned by digest on these releases.

The workaround has two parts:

1. Copy the verified chart into a registry that the team controls and that has immutable tags.
2. Set the exact version in the Application's source.

Values then go under `helm.valuesObject` in the `source` block. Argo CD 3.1 or later instead takes an `oci://` source with the chart digest in `targetRevision`.